**Actions, queries and automations across 1,000+ services**

More than a thousand services, written as "1,000+", is the scope claimed for one integration in the Claude marketplace. Across those services, its listing says, a user can have Claude run actions, query data and manage that user's automations. The integration making this claim is IFTTT, and the abilities apply after it has been connected to Claude.